**Q: My MCP tool just returns the server's clock and takes no arguments. I figured I could drop the input schema altogether, right?**

Keep it. `inputSchema` is a required field of `Tool` in the Model Context Protocol (MCP) 2026-07-28 schema, and that holds for tools with zero parameters too. Provide an object schema that accepts nothing:

```json
{
  "name": "get_current_time",
  "description": "Returns the current server time",
  "inputSchema": {
    "type": "object",
    "additionalProperties": false
  }
}
```

The `"type": "object"` line satisfies the rule that tool arguments are always JSON objects, and `"additionalProperties": false` with no declared properties means no arguments are accepted.